**Our agent has a big system section that never changes and a conversation that grows every turn. I've been planning to place every cache breakpoint by hand. Is that the recommended setup?**

The recommended placement for multi-turn agents on the Claude API mixes the two approaches to breakpoints, the markers that determine which part of the prompt is cached:

1. Put one explicit breakpoint on the static system prefix, which is your big unchanging section.
2. Use top-level automatic caching for the conversation tail, the part that grows as turns are added.

So only one breakpoint is placed by hand, and automatic caching covers the tail. The second half of this combination applies where automatic caching is available, so confirm that it is in your environment before relying on it.